`max_iterations_reached` and `failed` are outcome evaluation results in Claude Managed Agents (beta), reported in `result` on the `span.outcome_evaluation_end` event. Both bring the session to `idle`, under different circumstances. After `max_iterations_reached`, one final acknowledgment turn comes before the transition, and the grader runs no further evaluation. The `failed` result is returned when the rubric, the document of grading criteria, does not apply to the deliverables, as happens when the outcome's description and rubric contradict each other.